To hold a workspace's Sealed Safety Data in a Google Cloud Storage bucket in your own cloud account, you work through three stages. You check the policies of your Google Cloud organization, you create the bucket and test it, and you put it to use in a workspace. Although the bucket is yours, Sealed Safety Data isn't readable by your team. This arrangement is customer-owned storage in Enterprise Frontier Safeguards (EFS), which is in beta.